**Q: My helper stamps `cache_control` onto every tool definition it builds. Any trouble if some inline ones are deferred?**

Yes, the helper needs an exception. Under the Claude API beta `inline-tools-2026-09-15`, you defer a tool defined by value by setting `defer_loading: true` inside `definition`, and a deferred definition must never carry `cache_control`:

```json
{
  "type": "tool_addition",
  "tool": {
    "type": "tool_definition",
    "definition": {
      "name": "convert_units",
      "description": "Convert a measurement between units.",
      "input_schema": {"type": "object"},
      "defer_loading": true
    }
  }
}
```

For definitions that are not deferred, there are two possible locations for the cache marker: the `tool_addition` block or the definition itself. Choose one of them, because setting `cache_control` in both places is not allowed.